# No reply in Slack? A decision guide for the Claude Managed Agents bridge

The bridge in `managed-agents/slack` of Anthropic's claude-quickstarts repository receives @mentions at `/slack/events` and session-idle notices at `/managed-agents/webhook`. When a mention goes unanswered, the symptom points to the cause.

**Nothing reaches `/slack/events`, and no error shows.** Check the Slack app's Event Subscriptions page. The `app_mentions:read` bot token scope grants permission to see mentions but does not cause delivery. Event Subscriptions must be On, with a Request URL set and `app_mention` listed under "Subscribe to bot events."

**Sessions start, but the Anthropic webhook never fires.** Compare workspaces. An endpoint registered in the Console receives events only for sessions in that same workspace, so credentials from workspace A with an endpoint in workspace B produce zero deliveries, silently. The workspace picker on the Webhooks page must match the Workspace column on the API key, or the workspace that `ant auth login` signed you into.

**`chat.postMessage` returns `invalid_auth`.** Look at the token's prefix. An `xapp-` token is an App-Level Token, meant only for the Socket Mode WebSocket. The call needs the `xoxb-` Bot User OAuth Token from the OAuth & Permissions page, which appears only once a bot scope is added and the app is installed or reinstalled to the workspace.

**The reply is lost after a long run or a secret change.** The bridge posts only to routes it signed at kickoff. The signed text includes an issued-at time, and a route older than 24 hours is refused, so a longer agent run loses its reply unless `MAX_AGE_SECONDS` in `src/route-signature.ts` is raised. Rotating `SLACK_SIGNING_SECRET` invalidates the signatures of sessions still running; their replies are dropped with a log line.